JPMorganChase's Commercial and Investment Bank was the business Anthropic singled out for speed of delivery in its November 9, 2026 article on the firm's rollout of Claude. According to Anthropic, work in that bank moved into production faster with Claude. The firm then took the capacity gained and redeployed it against its business priorities.